**Q: I assumed Anthropic's frontend aesthetics prompt recommends a balanced palette, with colors spread evenly across the page. Is that right?**

No, it recommends the opposite. Anthropic's `<frontend_aesthetics>` prompt, a roughly 400-token set of design instructions for Claude from the November 12, 2025 article "Improving frontend design through Skills," states that dominant colors with sharp accents outperform timid, evenly distributed palettes. It also asks Claude to commit to one cohesive aesthetic, to keep it consistent with CSS variables, and to look to IDE themes and cultural aesthetics for ideas. Here is the instruction in full:

```
- Color & Theme: Commit to a cohesive aesthetic. Use CSS variables for consistency. Dominant colors with sharp accents outperform timid, evenly-distributed palettes. Draw from IDE themes and cultural aesthetics for inspiration.
```